A stationery shop has 120 notebooks left, and its owner, Leila, wants to know the day they will be gone. They sold 6 a day this week and 4 a day over the past four weeks. She also wants a date for a pen introduced two weeks ago.

The inventory-planner skill in Anthropic's Small Business plugin projects a stockout date by dividing stock on hand by the higher of the 7-day and 28-day daily velocities (units sold per day). For the notebooks, that is 120 divided by 6, or 20 days. The skill's reasoning: "Being early is cheap; being late loses the sale."

The pen gets no date. The skill never states a stockout date for an item with no reliable velocity. New items with two weeks of history and items whose sales were interrupted are flagged by name as "not enough history."